**Thinking summaries and thinking titles in streaming apps**

Thinking summaries describe the model's reasoning in condensed form. On Claude Sonnet 5.6, a summary is sent only once the reasoning has finished, so streaming summaries can't tell a user what is happening while the model is still at work. Thinking titles, a beta feature, can replace them, or the application can signal progress some other way. Applications built on LiteLLM, or on any client that waits for text, should also guard against timing out during the period when Claude Sonnet 5.6 is thinking.